A 1999 massively multiplayer online role-playing game (MMORPG), built in Visual Basic 6, was resurrected by a single person with Claude's help. That game is Era Online, and the story of its return is the subject of a session at Code w/ Claude 2026 titled "Era Online: Resurrecting a 1999 MMORPG with Claude Code".